To hold the team on one branch, a release engineer named Owen added Anthropic's official plugin catalog by hand with a `ref`. His organization has `allowManagedPermissionRulesOnly` on in Claude Code, and those plugins now prompt for tools that they pre-approve in `allowed-tools`.

In Claude Code v2.1.284 or later, the Anthropic sources exempt from that setting are built-in plugins and an official marketplace registered from Anthropic's GitHub organization with no `ref` or `path` field. Owen's `ref` removes his copy from that category. A source that qualifies looks like this:

```json
{ "source": "github", "repo": "anthropics/claude-plugins-official" }
```

In cloud sessions, synced plugins, which Claude Code downloads from the user's claude.ai account, are exempt too when claude.ai marks them as official. A separate exemption covers marketplaces declared in the managed `extraKnownMarketplaces` setting, which Owen's administrator could use.